Before anything is merged or deleted from a part of a trial forecast report, certain content is protected in substance. Appendix equations all stay, as do headline numbers and their intervals. For load-bearing steps, the ones whose parameters rank highest in the forecast's uncertainty, Claude preserves the grounding tables and figures along with the "Anchored on / Model choice / Why not / Swing" bullets. Closing "What the model says" bullets are retained where they exist. This is the first cutting step of the condense_part prompt in Anthropic's Clinical Trial Forecast skill.